A graduate student keeps having to correct small things in finished PDFs, such as a wrong date on a department form. While looking over an add-on for Claude, he wants to tell which of its actions have to do with editing pages.

In the PDF.net plugin for Claude, four tools relate to the editor. Tools are the named actions a plugin makes available, and these four are `open_pdf_document_editor`, `describe_editor_pages`, `apply_editor_command` and `open_in_web_editor`. The plugin's listing in the Claude marketplace gives these names among its 20 tools. It also says the plugin edits PDFs in place, with changing text, fixing dates and filling forms as examples. The student can look for the word "editor" in a tool name to pick out this group.